Changing `tools` in the middle of a conversation invalidates the prompt cache and can affect earlier thinking blocks. For an agent on the Claude Messages API that will answer slow calls with a running result and send their output later (async tools), this determines when to declare the tool that Claude uses for waiting. Holding it back until the first slow call appears would cause such a change. Include the `wait_20261101` entry from request one, and leave it in each following request that carries `tools`.